A freelance illustrator's contract with a children's app company has ended. The studio manager asked project owners to take her off their design projects, and now he wants confirmation without opening each project.

An administrator can get it from the Compliance API. When a member's access to a Claude Design project is revoked, the feed records a `design_project_member_removed` activity (object `DesignProjectMemberRemoved`):

```http
GET /v1/compliance/activities?activity_types[]=design_project_member_removed
```

Each record carries `design_project_id` for the project the member was removed from, `principal_id` for the member, and `principal_type` for the kind of member: "account" (a user), "compartment" (a named access group), or "trusted_service" (an authorized agent). The administrator picks out the records for the illustrator and compares their projects with her earlier `design_project_member_added` records to spot any project still missing a removal.